**Enrichr MCP Server: what it does and what it returns**

Enrichr MCP Server is a plugin in the Claude marketplace, made by Tianqi Tang. It is a Model Context Protocol (MCP) server, and its job is gene set enrichment analysis, which it carries out using the Enrichr API. The marketplace summarizes it in one line: "Gene set enrichment analysis using Enrichr API with multi-library support".

The phrase "multi-library support" refers to the gene set libraries that Enrichr makes available. The server gives access to hundreds of them, including GO (Gene Ontology), pathway, disease, tissue and drug libraries. Its multi-library enrichment analysis queries multiple Enrichr libraries simultaneously, so an analysis is not confined to a single library at a time.

Broad coverage on the library side is paired with a filter on the result side. All available gene set libraries from Enrichr are supported, but the server returns only statistically significant results, defined as those with adjusted p < 0.05. A result whose adjusted p value is 0.05 or higher does not meet that condition and is not passed on. The results that do meet it are returned for LLM (large language model) tools to interpret.

One kind of analysis is singled out among the listed features. Under the heading "GO Enrichment Analysis", the plugin lists a specialized tool for GO Biological Process enrichment analysis, in addition to including GO among the libraries that it can reach.